**Q: Ordering of AGENTS.md among the other instruction files in Claude Code?**

The agents-md mod's `prompt.context` hook puts each `AGENTS.md` where a project instruction file of the same directory would stand. The root's file comes first. A given file goes before the first project file from a deeper directory, and when there is no deeper one it goes after the last project file. In either case it lands before the engine's memory entries.

One case produces no placement at all. Plugins can stack on `prompt.context`, and a hook above agents-md may rewrite `claudeMd`, the text that the engine renders from the instruction files. The agents-md hook is then handed unknown files, and it adds nothing.